Three days ago, a travel-itinerary startup had to reload its database from a backup, because the old release of self-hosted Claude Managed Agents refused the migrated database. The deployment, now on 0.18.0, works again. Its operator normally has stale session files removed after a week and wants that behavior back.

The behavior is idle cleanup, which deletes a session's `/workspace` files after a set idle time. After any restore it can delete files that are still needed. Leave it off until your usual idle limit, such as 7 days, has passed since the restore. With a 7-day limit, this startup has four more days to wait.

A second condition is separate: a deployment on 0.17.x or earlier keeps cleanup off until the next upgrade. Once neither case applies, the operator copies the files worth keeping and then puts the limit back.